**Which credentials work for agents and environments in Terraform?**

Managed Agents resources, such as `anthropic_beta_agent` and `anthropic_beta_environment`, need a credential that acts in one workspace. With the Anthropic Terraform provider (`anthropics/anthropic`, in beta) on the Claude API, four kinds qualify:

- a plain `ant auth login`
- a Workload Identity Federation profile with the `workspace:developer` scope
- an API key scoped to a workspace
- an unscoped API key with `workspace_id` set in the provider block (provider 0.2.0 or later, and not an Admin API key)

A login usually suits a terminal and a federation profile suits a pipeline, with API keys as the fallback. After an `org:admin` login, switch back to a workspace login using `ant profile activate <profile>`.